A tool `description` in the Claude Messages API is the plain text in a tool definition that Claude reads when choosing tools. A good one covers four things:

1. What the tool does
2. When to use it, and when not to
3. What each parameter means
4. What it doesn't return

For a project lookup tool, the fourth item might read "This tool does not return permit or invoicing information."